**`claude_science_featured_connectors_enabled_list_changed` and `claude_science_featured_connectors_disabled_list_changed`**

These two update types appear in the `updates` array of a `ClaudeOrganizationSettingsUpdated` activity from the Claude API's `GET /v1/compliance/activities`. They record changes to the lists of featured connectors individually turned on, and individually turned off, for members in the standalone Claude Science desktop app. `current_value` and `previous_value` are optional arrays of connector id strings. Null or an empty list means none.

```json
{
  "type": "claude_science_featured_connectors_disabled_list_changed",
  "current_value": ["<connector id>"],
  "previous_value": []
}
```